On its first day with Claude Enterprise, a radio network runs a setup script that looks up target collections before uploading plugins. The script finds the empty "newsroom" collection that an admin just made, yet the organization's library is nowhere in the output.

Both results are expected from the Plugins API. `GET /v1/organizations/plugin_marketplaces` reveals a marketplace's ID even when it holds no plugin, and that ID is what an upload or a filtered plugin list needs.

```python
client = anthropic.Anthropic()

for m in client.organization.plugin_marketplaces.list(owner_type="organization"):
    if m.name == "newsroom":
        print(m.id)
```

The library marketplace is the exception. It shows up in the list only once something has first been created in it, either in claude.ai or through the API, so a setup script must tolerate its absence until then. The Python call above uses the `read:plugins` scope.